An event planner, Solène, is organising a three-day road trip for a client group travelling partly in electric cars. She has to find places in several ways: by a half-remembered name, near a hotel, within a district and along the drive. Is there a Claude add-on with more than one kind of place lookup?

Search is one of the TomTom location services that the TomTom Maps MCP Server provides, and the TomTom Maps plugin in the Claude marketplace lists seven search tools: `tomtom-fuzzy-search`, `tomtom-poi-search`, `tomtom-nearby`, `tomtom-poi-categories`, `tomtom-area-search`, `tomtom-ev-search` and `tomtom-search-along-route`. In these names, POI is the usual abbreviation for point of interest, and EV stands for electric vehicle. Solène can compare the names with her needs, then add the plugin from claude.com/marketplace/plugins/tomtom-maps using "Add to Claude".